A data team uses an autonomous agent to clean up spreadsheets for a sales dashboard. One morning a total looks wrong, and the analyst wants to see what was asked and what the tools returned during last night's run. Nobody was watching the live output, and the developer was about to build a database table just to log every message.

With Claude Managed Agents (beta), the record already exists. The service keeps the event history for a session, and you can fetch it in full. A session is a running agent instance performing a task, and events are the messages exchanged between the application and the agent: user turns, tool results and status updates.

The developer can fetch that session's history and read through it. Transcripts persist until you delete them, so the run remains available unless someone has removed it.